A chess-coaching app has a slider from "quick tip" to "deep analysis". Behind it, the code sets how many tokens the model may spend reasoning before it answers. After the developer points the app at the newer Haiku, every request fails with a 400.

The two served Haiku models control thinking (reasoning before the reply) in different ways. Claude Haiku 4.5 uses manual extended thinking: the request sets `budget_tokens`, and there is no `effort` parameter. Claude Haiku 5.5 has adaptive thinking only and returns a 400 for `budget_tokens`. Its control is `effort`, which runs from `low` through `max` and defaults to `medium`.

For Claude Haiku 5.5, the developer removes `budget_tokens` and maps the slider to effort levels, with `low` at the quick end and `max` at the deep end. Any code path that still calls Claude Haiku 4.5 keeps `budget_tokens` and leaves out `effort`.